# Who hears about a failure: your code or Claude?

Failures around tools in the Anthropic TypeScript SDK travel in one of two directions. Some surface as exceptions in the application, and others are handed to the model as part of the conversation that the beta `toolRunner()` method manages. The table sorts five cases. MCP stands for Model Context Protocol, and its helpers come from `@anthropic-ai/sdk/helpers/beta/mcp`.

| Situation | Outcome |
|---|---|
| `mcpMessages()` meets a value that the Claude API doesn't support | It throws `UnsupportedMCPValueError` |
| A tool from `mcpTools()` returns such a value | `toolRunner()` sends Claude a tool result with `is_error: true` |
| A tool's `run` throws `ToolError` | The error is reported back to the model |
| A tool's `run` throws a plain `Error` | Its message becomes a text content block |
| A tool's `run` returns an image of the failure | The model is shown the image |

Resource links and unsupported MIME types are examples of unsupported values. In the first row, the exception arises while a prompt is being converted for `anthropic.beta.messages.create()`:

```typescript
const { messages } = await mcpClient.getPrompt({ name: "my-prompt" });
const converted = mcpMessages(messages); // can throw UnsupportedMCPValueError
```

Here `mcpClient` is a connected MCP client. The same kind of value coming out of an MCP tool produces no such exception, as the second row shows.

`ToolError` is imported from `@anthropic-ai/sdk/resources/beta/messages` and takes a string or text blocks. The limit comes from the Claude API, which rejects an error result with any other content. That explains the last row: an image has to be returned from `run`, not thrown.

```typescript
return [
  {
    type: "image",
    source: { type: "base64", data: result.screenshot, media_type: "image/png" }
  }
];
```